**What does `-api-version auto` actually pick, and will it notice when my cluster is upgraded?**

Under `-api-version auto`, `cma-dispatcher` (the Kubernetes dispatcher that creates a sandbox per CMA session) looks at which Agent Sandbox API versions the cluster serves. It takes `v1beta1` when the cluster serves both `sandboxes` and `sandboxtemplates` at that version, and `v1alpha1` when the cluster serves both at that one instead. If neither version serves both resources, the dispatcher does not start.

It will not notice an upgrade while running. The dispatcher asks once, at start. One that took `v1alpha1` needs a restart when the cluster stops serving `v1alpha1`. Note that `auto` also needs `-claim-mode` to be set.